**Some users get "Couldn't download Claude's workspace," others get "Couldn't install Claude Code." Claude Desktop, Claude for Government. Same root cause?**

Yes. Claude Desktop couldn't fetch a complete, verified copy of the Cowork workspace or the agent helper (the component that contains Claude Code) from `downloads.claude.ai`. These messages all point there:

- **Couldn't download Claude's workspace**
- **Failed to start Claude's workspace**, when a download error appears under it
- **Couldn't download Claude Code** or **Couldn't install Claude Code**, when a session fails to start

Before Claude Desktop 6.6395.0, Chat and Cowork worded that session failure as "Host Claude Code binary not available". For the repair steps, follow "Cowork workspace or Claude CLI fails to download" in the Claude Desktop documentation.